**We track beta dependencies in anything we deploy. How does the Claude Enterprise MCP tunnel stack handle certificates, and is any of that beta?**

One piece is. The tunnel stack is the set of containers that connects your private Model Context Protocol (MCP) servers to claude.ai, and its setup component, `setup`, uses the tunnel certificate API, which is in beta. The exception is an install where you use your own certificates.

In a typical install, `setup` creates the server certificate for the `mcp-proxy` container along with the certificate authority (CA) that signs it. It adds that CA to the tunnel with a setup token so that Anthropic can verify the certificate, and scheduled runs renew the certificate. Record the beta dependency if you let `setup` manage certificates this way.